# Briefing: verifying a Python Agent SDK application before deployment

**Subject.** Anthropic's Agent SDK Development Plugin includes `agent-sdk-verifier-py`, an agent that examines Python applications built on the Claude Agent SDK. Its TypeScript counterpart is `agent-sdk-verifier-ts`.

**Timing.** Both verifiers are intended for three moments: after a new SDK project is created, after an existing application is modified, and before an application is deployed. The plugin's best practices repeat the last point and call for running the verifier before deploying to production.

**How to start it.** The verifier runs automatically after the `/new-sdk-app` command creates a project. At other times a plain request triggers it, such as "Verify my Python Agent SDK application" or "Check if my SDK app follows best practices". The TypeScript wording is "Verify my TypeScript Agent SDK application".

**Scope for Python.** The agent reviews the SDK's installation and version, the Python environment setup in `requirements.txt` and `pyproject.toml`, SDK usage and patterns, and agent initialization and configuration. It also covers environment and security (`.env`, API keys), error handling and functionality, and documentation completeness.

**Reading the result.** The overall status is one of PASS, PASS WITH WARNINGS or FAIL. Critical issues are those that prevent functionality, whereas warnings concern suboptimal patterns. The report also lists passed checks and offers specific recommendations with SDK documentation references.

**Related practices.** The plugin advises always using the latest SDK version, never committing `.env` files or hardcoding API keys, following the SDK documentation, and creating test cases for the agent's functionality. TypeScript projects have one more item, which is running `npx tsc --noEmit` regularly.